The `enabled` flag, used at two levels of an `agent_toolset_20260401` entry, narrows a Claude Managed Agents agent to part of the built-in toolset (beta header `managed-agents-2026-04-01`). Set to `true` in `default_config`, it turns the tools on by default. Set to `false` on a named tool in `configs`, it removes that tool. The agent ends up with the tools that were not switched off.

```json
{
  "type": "agent_toolset_20260401",
  "default_config": { "enabled": true, "permission_policy": { "type": "auto" } },
  "configs": [
    { "name": "web_fetch", "enabled": false },
    { "name": "web_search", "enabled": false }
  ]
}
```